**Q: I combined vector search with BM25 because I thought hybrid search fixed ranking problems for good. But my results still come back in a weird order when people use abbreviations. Did I build it wrong?**

Probably not. Hybrid retrieval, meaning vector search plus BM25 with merged results, works well but still has rough edges. Queries with specific terms or abbreviations can produce results that aren't perfectly ordered. A question like "What did the eng team do with INC-2023-Q4-011?" might put a cybersecurity section first even though a software engineering section answers it better. The fix taught in the Claude Academy course "Claude with Amazon Bedrock" is LLM-based re-ranking: after merging, send the results and the question to Claude and ask it to reorder them by relevance. Expect higher latency, since you wait for Claude's response.